**`Couldn’t start Claude Code on the remote host` and `Claude Code is missing on the remote host`**

These two messages belong to SSH sessions in the Claude Code Desktop app, where Claude Code runs on a remote machine. `Couldn’t start Claude Code on the remote host` and `Claude Code is missing on the remote host` share one fix. Select **Try again**, or send your message a second time. Either action reinstalls Claude Code on the remote machine.